A code-security scanner built on the Claude API earns a perfect score on its set of clean repositories. Later the developer discovers that the test runner had crashed on every one, returned an empty list, and been credited with finding nothing.

The eval's grader, the component that assigns scores, must distinguish two events. In one, the model asserts a negative, such as "no vulnerabilities found". In the other, no answer is produced because the output was empty, crashed, truncated or unparseable. If both receive the same label, a runner that errors on every input scores identically to one that looked carefully and found nothing.

The developer should give the two events different labels, so that only an asserted negative earns credit. This check applies to detection, classification and retrieval evals in which "none" is a valid answer.